Rust is the Claude SDK language without a tool runner, the beta helper that automatically runs tools when Claude calls them, handles the request/response cycle and manages conversation state. The helper exists in the Python, TypeScript, C#, Go, Java, PHP and Ruby SDKs. A Rust program that gives Claude tools uses the manual loop instead, handling tool calls, tool results and conversation management in its own code.